An employee who is about to leave an agency should bring over their old web app conversations while still there. Timing matters because the copy depends on that person signing in with their work account, and no administrator can export the conversations instead. Agencies moving to Claude Desktop connected to Claude for Government should have such staff complete the Claude for Government Web import ahead of their departure.